More choice over two decisions, how agents get built and where Claude gets deployed, was the stated aim of Anthropic's announcement at AWS re:Invent. That announcement added two options for building with Claude on AWS. For agent building, the new option was Claude Managed Agents for Amazon Bedrock. For deployment in a customer's own data center, it was Claude via AWS AI Factories.